**On-call dialogue: walking a new engineer through a Kubernetes downgrade**

Priya is pairing with Tom on his first redeploy of an older self-hosted Claude Managed Agents release, coming from 0.20.0.

**Tom:** Can I start scaling things down?

**Priya:** Two of the preparation edits are still open. Our research agent has the `multiagent_20261001` type. Change its `multiagent` type to `coordinator` while 0.20.0 is up, or the old release refuses its sessions or drops its subagents. For an agent without subagents, you'd remove `multiagent` instead.

**Tom:** And the second?

**Priya:** Put our current limit in `server.resources.limits.memory` in the old server values file. That's `6Gi` unless someone changed it. The old chart allows 4 GiB, which permanently ends any session with a thread over 512 MiB.

**Tom:** Done, and clients are stopped. How do I find the server Deployment?

```bash
server=$(kubectl -n cma-server get deployment -l anthropic.com/role=server -o jsonpath='{.items[*].metadata.name}')
```

**Priya:** The servers aren't first, though. In each environment's namespace, scale `cma-dispatcher` to 0 replicas, since the dispatcher manages sandboxes. Wait for pods labeled `anthropic.com/role=dispatcher` to be deleted, then delete those labeled `anthropic.com/role=sandbox`. After that, run `kubectl -n cma-server scale deployment/$server --replicas=0`.

**Tom:** Then both charts together?

**Priya:** One after the other. From the old archive's top directory, the server chart comes first:

```bash
helm upgrade cma-server kubernetes/server/chart --namespace cma-server -f cma-server-values.yaml --wait
```

With autoscaling, that won't start stopped servers. When it succeeds, run the sandbox chart per environment, substituting its Helm release name, namespace and values file in `helm upgrade cma kubernetes/chart --namespace cma -f cma-values.yaml --wait`.

**Tom:** What if the migration log says `cannot downgrade`?

**Priya:** Let Helm fail, skip the sandbox chart, and restore the database backup.